# Lab exercise: detect missing advice in a two-turn chat

**Goal.** Run a Python SDK conversation with the advisor tool (beta), where Claude Sonnet 5 does the work as executor and consults `claude-opus-5-6`, and print a line whenever an advisor call fails.

**Step 1.** Define the tool and a helper. Each call uses `client.beta.messages.create` with the same arguments, and each reply is appended in full before the next user message.

```python
client = anthropic.Anthropic()

tools = [{"type": "advisor_20260301", "name": "advisor", "model": "claude-opus-5-6"}]
messages = []


def ask(text):
    messages.append({"role": "user", "content": text})
    response = client.beta.messages.create(
        model="claude-sonnet-5",
        max_tokens=16000,
        betas=["advisor-tool-2026-03-01"],
        tools=tools,
        messages=messages,
    )
    messages.append({"role": "assistant", "content": response.content})
    for block in response.content:
        if block.type == "advisor_tool_result":
            if block.content.type == "advisor_tool_result_error":
                print("advisor failed:", block.content.error_code)


ask("Plan a log parser in Rust.")
ask("Now make it stream its input.")
```

**Step 2.** Explain why the loop inspects blocks. An advisor failure arrives as the `content` of an `advisor_tool_result`, with type `advisor_tool_result_error` and an `error_code`. The request succeeds, and the executor proceeds without further advice.

**Step 3.** Interpret these outputs:

- `overloaded`: the advisor sub-inference hit capacity limits.
- `too_many_requests`: it was rate-limited.
- `execution_time_exceeded`: it timed out.

**Step 4.** Add `"max_uses": 1` to the tool definition and start a fresh conversation. If the executor tries a second advisor call within one turn, the script prints `max_uses_exceeded`, and it prints the same code for each further attempt in that turn.

**Extension.** The helper ignores `stop_reason: "pause_turn"`. Add a loop that resends the history unchanged while a response ends that way.